Hana wrote one Rust function that prints a saved agent note, and it works on the values she gets after creating or fetching a note. When she feeds it the entries from an overview of the whole store, the types no longer match.

This is expected in the Anthropic Rust SDK. On the beta client `client.beta().memory_stores().memories()`, the method `list(MemoryListParams)` calls `GET /v1/memory_stores/{memory_store_id}/memories` and returns `Page<BetaManagedAgentsMemoryListItem>`. The items in that page are `BetaManagedAgentsMemoryListItem` values, whereas `create`, `retrieve` and `update` each return `BetaManagedAgentsMemory`.

```rust
// params: MemoryListParams
// returns Page<BetaManagedAgentsMemoryListItem>
client.beta().memory_stores().memories().list(params).await
```

Hana can write a second function for the list item type, or call `retrieve(MemoryRetrieveParams)` for a particular memory when she needs a `BetaManagedAgentsMemory`.